**Q: I always kept Claude set to Haiku 4.5, and now it says Haiku 5.5. I never touched the setting, so who changed it?**

Claude made that switch for you. When Claude Haiku 4.5 was removed from the model selector on October 29, 2026, anyone on the Free, Pro, or Max plan who had it as their selected model in chat, Claude Cowork, or Claude Design was moved to Claude Haiku 5.5, its replacement. The change included Claude Desktop and Claude Mobile.

You aren't locked into Haiku 5.5. In a chat, click the model name next to the send button and choose another model, or click "More models" for additional options. Haiku 4.5 is no longer among those choices on these plans.